**Where to Start with Zoom Virtual Agent on iOS: A Briefing**

Anthropic's knowledge-work-plugins repository on GitHub includes a partner-built Zoom plugin, a Claude plugin for planning, building and debugging Zoom integrations. Inside its Virtual Agent skill is a short file, `skills/virtual-agent/ios/references/ios-reference-map.md`, which works as an index for iOS developers. It lists official Zoom documentation and then records a few patterns observed in the iOS sample code.

The map names four core documents, all hosted under developers.zoom.us/docs/virtual-agent/ios/:

- Get started: https://developers.zoom.us/docs/virtual-agent/ios/get-started/
- Integration scenarios: https://developers.zoom.us/docs/virtual-agent/ios/integration-scenarios/
- JavaScript events: https://developers.zoom.us/docs/virtual-agent/ios/javascript-events/
- Resources: https://developers.zoom.us/docs/virtual-agent/ios/resources/

Two of the map's observations bear on how a developer reads the samples next to those documents. The first concerns language. The samples exist in Objective-C and Swift variants, and the map reports that both expose equivalent bridge behavior. On that account, a developer can study the variant in the language the app already uses and expect the bridge to act as it does in the other.

The second concerns naming. According to the map, the message handler constants in the sample code "still use legacy naming." Anyone who meets those constants in a sample should keep in mind that the map describes their names as legacy ones rather than current terminology.

Both points are the plugin's observations about the sample code, filed under the heading "Observed Sample Patterns," and the map keeps them apart from the four links to Zoom's own documentation.